An engineering manager, Devon, has been asked by his team to approve one more add-on for their coding agent. He wants to know whether anyone has measured a difference, or whether the benefit is only asserted.

For the Modern Web Guidance plugin, which supplies coding agents with up-to-date web platform expertise, the Claude marketplace listing cites evaluation results. According to the listing, agents scored roughly 50–57% accuracy without the guidance and 78–88% with it. Both figures are ranges, and the listing marks the comparison as approximate with the word "roughly". Devon should record them as the listing's own reported results: about 50–57% before, 78–88% after the guidance is added. That gives him a stated measurement to weigh when he answers his team.